The safety check on shell commands in Claude for Government's Chat and Cowork was changed in release 2026.12.16.1 to run even when Auto mode is off. The change applied on Claude Desktop 19.28495.0 or later. When the check flagged a command, Claude skipped that command.